**Q: We have both Xero and QuickBooks connected. I figured the month-end-prep skill would add the numbers from both to get the full picture. Does it?**

No, the skill forbids that. Month-end-prep, part of Anthropic's small-business plugin, tells Claude never to sum a figure across two ledgers. It treats ledgers as peers, which means any connected ledger can run the close. When two are connected, Claude is told to ask you which one holds the books being closed. The other ledger is read only for what it uniquely holds. In your case, expect a question about whether Xero or QuickBooks holds the books before the close runs on one of them.